**Claude Code's `--json-schema` flag**

`--json-schema` is a Claude Code command-line flag whose value must be a valid JSON Schema, the standard format for describing the shape of JSON data. When the schema supplied is not valid, Claude Code responds with a command-line error that names the flag:

```text
Error: --json-schema is not a valid JSON Schema
```

The message means the supplied value does not meet that requirement.